**Empty `thinking_delta` events during Claude Opus 5.6 reasoning**

An empty `thinking_delta` event arrives roughly once per second while Claude Opus 5.6 is thinking in a streamed request. It matters with this setting:

```text
display: "summarized"
```

Claude Opus 5.5 streams each thinking summary as the reasoning happens, whereas Claude Opus 5.6 holds each one until that reasoning is finished; the remainder of the response streams as before. Streaming clients should show progress through the gap, and any idle timeout should be reset on every event of any kind.